Workers in self-hosted Claude Managed Agents are the programs that carry out an agent's shell and file tools. They poll the server, `cma-server`, take work from it, and run those tools in your sandboxes, the isolated workspaces that you host. A worker comes in one of two forms: an `ant beta:worker` command from the `ant` CLI, or an SDK worker.